**`stream_turn` in the anthropics/commerce-agents reference agents**

`ShoppingAgent.stream_turn` and `MerchantAgent.stream_turn` each run one turn of conversation in the reference agents of the GitHub repository anthropics/commerce-agents. Both methods live in their runtime's `orchestrator.py`. During a turn, the model reads the cached prompt, calls tools, and finishes with text plus presentation calls. When the model requests several tools in a single round, those calls run concurrently. A single model owns the whole conversation, and the design has no router, no classifier and no hand-off.